**Annotated trace: a text editor tool session, message by message**

This trace follows an application that gives `claude-opus-5-6` the text editor tool (`str_replace_based_edit_tool`) through the Messages API. Each entry notes who sends what.

**1. Application to Claude.** The user prompt reads: "There's a syntax error in my primes.py file. Can you help me fix it?"

**2. Claude to application.** Inspection comes first. Claude decides what it needs to see, and the response holds a `tool_use` content block:

```json
{
  "type": "tool_use",
  "id": "toolu_01A09q90qw90lq917835lq9",
  "name": "str_replace_based_edit_tool",
  "input": {"command": "view", "path": "primes.py"}
}
```

The same command can point at a directory instead of a file.

**3. Application to Claude.** The application takes the path, reads the file, and appends a new `user` message whose content includes a `tool_result` block with the contents. For a directory, it would return the listing.

**4. Claude to application.** Having read the file, Claude might ask for an edit. Existing text has to change here, so the command is `str_replace`; adding text at a given line number would call for `insert`. The block's `input` is:

```json
{
  "command": "str_replace",
  "path": "primes.py",
  "old_str": "for num in range(2, limit + 1)",
  "new_str": "for num in range(2, limit + 1):"
}
```

**5. Application to Claude.** Three values come out of that request: path, old text, new text. The application performs the swap in the file and reports the results.

**6. Claude to application.** After two tool requests and two results, Claude writes a complete explanation of what it found and what it changed.